Claude Code v2.1.331 is the minimum version for `/ship`, the pull request command, when a session runs on a third-party provider or through a Claude apps gateway. Other sessions that are missing the command have a different fix, which is to unset whichever variable switches off feature-flag fetching, `DISABLE_TELEMETRY` for example. Both cases fall under one check for a missing `/ship`: whether the session skips feature-flag fetching.